**Setting Desktop home to standard or off in Claude Desktop**

With v2.31226.0 (2026-10-08), organizations that manage Claude Desktop gained a Desktop home setting with a choice between `standard` and `off`. In a JSON configuration, whether a local file or bootstrap remote configuration, the choice belongs under `chatSurface`. This example selects `off`:

```json
{
  "chatSurface": {
    "desktopHome": "off"
  }
}
```

An MDM deployment through a plist or the registry writes the value to the enum key `desktopHome`.